**Couldn't load Anthropic's Pricing page. Any way to work out what our org pays per token on the Claude API?**

If you have access to the Usage and Cost Analytics API, you can derive effective realized rates from your own reports as a fallback. Read both endpoints over the same date range:

```
GET /v1/organizations/analytics/cost
GET /v1/organizations/analytics/usage
```

Divide each cost amount, which is in cents, by the matching token count from the usage report. The result is the rate your organization realized per token over that range. Group both reads by `model` and `service_tier`, group the cost read also by `token_type` to pair the rows, and drop the `priority` rows. State in your audit that the Pricing fetch failed. Without these reports, get the current rates from someone who has them; individual accounts have no credential for this API.